Maliq Lawrence, Product Manager at the accounting firm Armanino, led a formal evaluation of the models available on Amazon Bedrock. He reported that many of the other large language models (LLMs) the firm evaluated produced responses too robotic for its use cases and would not meet its expectations for customer-facing workflows. Claude was different in his view, because it "provides a really personalized feel." Anthropic's case study on Armanino names the Claude 3 model family in describing the firm's choice.